**Troubleshooting Claude Tag tasks**

These entries cover tasks handed to Claude Tag (`@Claude`) in a workspace channel.

**Nothing has arrived for a while.** Quiet usually means that Claude is working, because it usually reports blocked work in a reply. A new reply appears when Claude has a question, a problem it cannot solve alone, or the finished work. Check the thread for an unanswered question, since Claude waits for the answer.

**There are no progress notifications.** A longer task gets a single checklist message that Claude updates as it goes, and the updates send no notification. Open the thread and look for items ticked off since the last visit. To be alerted, say in the request that you want a message at the bigger decision points.

**An edit to the request was ignored.** Editing a message that was already sent has no effect. Send the change as a new reply in the task's thread. A top-level message would start a new task.

**Claude looked in the wrong place or could not reach the right one.** Ask `@Claude what can you access from this channel?` to see what is available. Then move the task to a channel that has the tool, or ask an admin to connect it. The same question, asked before delegating, catches the gap early.

**The result is incomplete.** Ask which sources or channels Claude searched. It may have been blocked from some that you wanted it to use, or it may have stopped the task early.

**The result misses the point.** If the request was unclear, reply with a rewrite that states what you want, the form, what to prioritize and where to look.